**Using a full style guide with Claude Tag**

Claude Tag can work from a marketing team's complete style guide in Slack, and there are two ways to supply it. One is to link the document in the channel. The other is to store it in a connected tool that Claude can read; knowledge and docs connections include Google Drive, Notion and Confluence. Re-describing the guide's contents in channel memory, the entries saved with "remember for this channel", is the approach to avoid, because long entries crowd out everything else.